Configuration keys for the now-closed Claude Science desktop app were set organization-wide by deploying a config.toml file to every member's computer, but two settings had a central alternative. The package mirror and the sandbox network allowlist could each be defined a single time and apply to all members. The place to do that was **Organization settings** > **Claude Science**. Claude Science itself has since moved into Claude.